**Claude Marketplace: connector and plugin count**

Claude Marketplace, the place where Anthropic gathers connectors and plugins, Claude-powered agents and products, and service partners, offers more than 2,000 connectors and plugins to choose from. Anthropic gave that number when it announced that Claude Marketplace was available. The figure refers to the connectors and plugins category, which is one of the marketplace's three categories.